# Wonder: a design canvas made of code

Wonder is a plugin in the Claude marketplace for creating and editing designs with Claude. Its working surface is a canvas, and every design on that canvas is real code. Access runs in both directions: Claude can read what is on the canvas and can write to it.

## The connection

The link between Claude and the user's canvas is called Wonder MCP, and it connects the two directly. Through it Claude does three kinds of work. It inspects what already exists, namely designs, components, variables and documentation. It creates new screens and flows. It also edits designs in place.

## Why the code basis matters

Wonder's listing draws a line from how the product is built to what Claude handles. Wonder is built on real HTML and CSS, and for that reason, the listing says, Claude "works with the actual design structure and styling instead of screenshots."

## Elements in the tool list

Six of the plugin's tools have names that refer to elements. Three names point to finding or reading:

- `find_elements`
- `get_element_code`
- `get_element_tree`

The other three names point to changes:

- `duplicate_elements`
- `rename_elements`
- `delete_elements`

The split mirrors the read and write access that Claude has to the Wonder canvas. The two names beginning with `get_element_` use the singular form, while the remaining four end in the plural `_elements`.